**Which Claude Code came with the late-October 2026 desktop releases?**

An administrator comparing a computer on Claude Desktop v4.29.0 (2026-10-27) with one on Claude Desktop v4.4212.0 (2026-10-29) would find the same Claude Code version bundled in both. The desktop version numbers differ, but the release notes for each listed one identical bundled version: Claude Code 2.1.309.